Every afternoon, a graduate student in materials chemistry repeats the same loop. He asks a chatbot for a script, pastes it into a terminal, runs it, and pastes the errors back. Database searches happen in another browser tab, and heavy jobs go to a distant machine by hand.

Claude Science (beta) brings tools for these kinds of chores into Claude. It can write analysis code and also run it, it can search scientific databases, and it can connect to remote compute, meaning computing resources located somewhere other than his own laptop.

He can open it at claude.ai/science. Claude Science is rolling out on Pro, Max, Ultra, Team, and Enterprise plans, and on Team and Enterprise an Owner or Primary Owner needs to enable it first.